**Q: Claude Code claims it can't refresh my login because the disk is full, but I have plenty of free space. Is the error wrong?**

Not necessarily. Claude Code shows the same message when you've run out of disk quota or of inodes on the disk holding its config directory (`~/.claude` unless `CLAUDE_CONFIG_DIR` is set), even though the disk reports free space.

Delete your own files on that disk and try again. If the message returns, change what you delete: remove many small files instead of a few large ones. Every file takes one inode regardless of its size, so deleting one huge file frees just a single inode. Signing in again doesn't help until this is cleared.